A paralegal drafting a note to the IT manager wants to reassure him that the cancellation deadline on a software contract won't be missed. The easy sentence is "I've added it to the tracker." The stakeholder-summary skill, in the commercial-legal plugin of Anthropic's claude-for-legal repository, tells Claude not to write that sentence, or equivalents such as "it's in the tracker," "tracked" or "set a reminder," until it has verified one thing: that the plugin's `renewal-tracker` skill has actually been run for this contract.

The check is concrete. Claude is told to look in the outputs folder or the matter folder for a `renewal-tracker` output that names this counterparty or agreement. Only when such an output exists can the summary tell the IT manager that the renewal is tracked.